**The recommended addition to a wait answer when the user speaks**

A wait answer, the `tool_result` for Claude's `wait` call in Claude API async tools (on models that support them), goes out as soon as the user sends a message: stop holding the call. Put the user's text last in the same message, after any late results. If a call stays running, Anthropic recommends appending a space and this text to the answer's `content`:

```text
If a message from the user follows that you have not answered and it needs a tool call, make that call now. Otherwise write your reply in a response with no call, even if you can only say that the work is still running. Do not call wait in that response.
```